# Design note: what Claude Code managed settings do not guarantee

Managed settings sit above user, project, local and `--settings` values in Claude Code, apart from a few security-sensitive exceptions where a stricter lower value still counts. A rollout plan should also record the gaps below.

**Scope.** The policy binds Claude Code and nothing else. When a developer calls the API from a different tool, none of these settings apply.

**Machine administrators.** A developer who has administrator rights locally can edit the managed source itself. This is why MDM tooling can redeploy the profile or file on a schedule, and it explains the existence of the HKLM registry and the macOS managed preferences domain.

**Server-managed settings.** Settings delivered remotely have two weak points. They are cached locally, and an edit a developer makes to that cache can apply at startup. Separately, running Claude Code with a Console organization's API key taken from a repository's settings can cause the developer to lose server-managed settings.

**Sandbox width.** `allowManagedPermissionRulesOnly` limits which permission rules from user, project and local files and from `--allowedTools` apply, but two kinds of developer-added allow rule still widen the sandbox:

- `WebFetch(domain:...)` rules. These can be stopped by setting `allowManagedDomainsOnly` to `true`.
- `Edit` rules in the developer's user settings or `--settings` file. No lock shuts these out.

A policy that closes the first of those two looks like this:

```json
{
  "allowManagedPermissionRulesOnly": true,
  "sandbox": {
    "network": {
      "allowManagedDomainsOnly": true
    }
  }
}
```

The `Edit` gap remains after this change and should be listed as a known limit.